**Model restriction and PreModelSwitch messages in Claude Code**

`Model ... is restricted by your organization's settings` and `Model ... is not available. Your organization restricts model selection.` are Claude Code request errors showing that organization settings block the chosen model. `Model switch ... blocked by a PreModelSwitch hook` is a separate request error with a different cause: a hook named PreModelSwitch stopped the switch from one model to another. The text of each message identifies the blocker, either the organization's settings or the hook.